**Changes appear in a folder marked read-only**

A new git worktree or an edited file can turn up in a read-only folder on an SSH host. Claude Desktop and Claude Code may have made the worktree themselves. An edit could come from the session's terminal, even from commands Claude ran there, or from shell commands where the sandbox isn't running. MCP servers on the host, hooks in the host's Claude Code configuration, hooks of copied plugins, and mods in host-installed plugins can write too. None of them is held back by `mode` `ro` on an `allowedWorkspaceFolders` entry.